Technical writer Hana keeps interrupting engineers in Slack to ask where a setting lives in the codebase. Meanwhile her teammate refreshes a pull request page all afternoon, and a list of "we'll clean that up later" items grows in a pinned message.

All three fit "Work with GitHub", a use case of Claude Tag (Claude in Slack) meant for engineering and for anyone with repository questions. Claude answers repository questions right in the thread, watches pull requests on a person's behalf, and turns postponed chores into draft pull requests. Hana mentions `@Claude` with her question rather than pinging an engineer, and her teammate asks Claude to watch the pull request. The requirement is GitHub as a connection, which is a tool an admin has linked for the channel. Without it, an admin needs to add it first.